**We got user profiles working on one cloud and are about to add a second. What should I expect to change?**

Expect up to three things to differ, because the cloud platform through which you use Claude decides each of them. A user profile ID attributes a request to one of your end customers, and the platform determines:

1. Which organization holds the user profiles.
2. What has to be linked to that organization first.
3. Where each request carries the ID.

Amazon Bedrock, for example, needs each AWS account that sends IDs linked first, and it takes the ID in the request body. Claude Platform on AWS needs no link when the profiles are created in your organization there, and it takes the ID in the `anthropic-user-profile-id` header. Check all three points for the new platform.